A retired bus mechanic named Terrence once bought a seat behind a pillar, and he has been wary ever since. Before he spends money on a basketball game with his grandson, he wants three answers: whether seats are still left, what they cost right now, and how well he will see from them. He is also tired of repeating what he likes every time he searches.

StubHub's listing on the Claude marketplace addresses each point. According to the listing, StubHub in Claude gives access to live ticket availability, pricing and view quality in real time. Availability answers whether seats remain, pricing answers the cost, and view quality speaks to his worry about the pillar. The listing also says this comes "with an assistant that remembers your preferences."

Terrence can add StubHub from claude.com/marketplace/plugins/stubhub with the "Add to Claude" button.